**Why a provisioned person's SSO login may not reach their Claude seat**

A person can hold a seat provisioned through Okta SCIM and still fail to reach it after signing in. Claude looks up the seat by comparing the email in the SAML or OIDC login with the email received at provisioning, and only an identical string counts. Because Okta configures provisioning under Provisioning → To App and single sign-on under Sign On, an admin can point them at two different user profile fields. On Claude Enterprise plans and in Console organizations with SCIM, this condition is called an Okta SSO/SCIM email mismatch.